**Q: Am I right that an Anthropic key alone won't run the ElevenLabs <> Claude cookbook, and that I need a second key?**

That's right. The ElevenLabs <> Claude cookbook, the voice assistant example in Anthropic's claude-cookbooks repository, needs two API keys. The ElevenLabs key comes from elevenlabs.io/app/developers/api-keys, and the Anthropic key comes from console.anthropic.com/settings/keys.

Both go into a `.env` file, which is created by copying the example file:

```bash
cp .env.example .env
```

Then edit `.env` and set `ELEVENLABS_API_KEY` and `ANTHROPIC_API_KEY`:

```
ELEVENLABS_API_KEY=your_elevenlabs_api_key_here
ANTHROPIC_API_KEY=sk-ant-api03-...
```

The values shown are placeholders to be replaced with the real keys.